WG Consensus is how a Model Context Protocol (MCP) Working Group (WG) reaches binding decisions, such as technical designs and spec changes, under SEP-2149 (Final, created 2025-01-15). It has three steps, and each is attempted before moving to the next. Step 1 is lazy consensus, the default, in which an unblocked proposal is accepted at its deadline. Step 2 is a formal vote, used when lazy consensus is blocked. Step 3 is escalation: the Lead takes the matter to Core Maintainers if the vote has no quorum, does not pass, or is contested.